A student on a tight budget clones the anthropic-sdk-python repository and hesitates before running its tests, worried that they will send requests to the real Claude API. A default run doesn't. According to the repository's CLAUDE.md, nothing in a default run calls a real endpoint, and the tests that do call one, the live tests, are skipped. `./scripts/test` starts a Steady mock server on port 4010 unless `TEST_API_BASE_URL` is set.

Later she may want to run the live tests deliberately. Those run only when the environment variable `ANTHROPIC_LIVE` is set to `1`:

```sh
ANTHROPIC_LIVE=1 ./scripts/test
```

Leaving that variable unset keeps those tests skipped.